Adaptive thinking at `low` effort is where thinking-off code should land when it moves from Claude Sonnet 5.5 to Claude Sonnet 5.6. Keeping the old configuration isn't possible in the Claude API. The older model disables thinking with `thinking: {"type": "between_tools"}`, and the newer model rejects that value with status 400. The rejection is easy to recognize, because its message starts with this sentence:

```text
"thinking.type.between_tools" is not supported for this model.
```